**Reload or restart? Exact commands after switching PgBouncer to session mode**

*We operate PgBouncer ourselves for self-hosted Claude Managed Agents. Mode is now set to `session`. Is a reload enough, or what do I run?*

A reload alone isn't enough. Since you run PgBouncer yourself, stop it with its `SHUTDOWN` command and start it again.

If you reload it instead, or a provider manages it, restart the Managed Agents servers right after the change. On Kubernetes:

```bash
kubectl -n cma-server rollout restart deployment -l anthropic.com/role=server
```

On Docker Compose, from the running stack's directory:

```bash
docker compose restart cma-server
```

On release 0.15.0 or earlier, the Compose service is named `cma-onprem`, so use that name. Without one of these restarts, some API requests fail and sessions can stop answering for several minutes.